The fallback list is the set of models that Claude Platform's client-side fallback middleware retries a refused request on. Client-side fallback is a beta SDK feature, and the contents of this list decide whether it runs at all. If the list is empty, the middleware is turned off and never retries a refusal, even for calls to the beta Messages method such as `client.beta.messages.create`.